**Recording how many processes and threads one session uses**

To learn the most processes and threads that a Claude Code cloud session uses on a self-hosted runner (public beta, Team and Enterprise plans), put a single session through a build that represents your normal workload. There are two ways to get the number from the runner's cgroup directory. The direct one is to wait for the build to end and then read `pids.peak`. Where that file doesn't exist, sample `pids.current` every second during the build and note the largest reading. Sampling misses any spike that falls between reads, so the true peak may be higher.